# Configuration review: a Claude Tag channel rule plan

An Owner drafted this plan for Claude Tag channel rules, which attach bundles of access to Slack channels by name pattern. The organization has two paired workspaces.

```text
1. On the bundle's page, add the place  INC-*  to cover both workspaces
2. Put three bundles on that pattern (counts as 1 rule)
3. Edit the Org-wide pattern from a workspace's page
4. Attach the elevated-credentials bundle to  *-ops*
```

**Item 1.** Patterns are lowercase, so write `inc-*`, where `*` matches any run of characters (`?` would match exactly one). The route also falls short. On a bundle's page you select **Add place** under **Where it applies**, type the pattern under **Where**, select **Create channel group**, choose a workspace under **Applies to** since there is more than one, and select **Add**. That rule saves at once and covers only the chosen workspace.

**Item 2.** The count is three. A rule with several bundles counts once per bundle toward the limit of 50 channel rules per scope.

**Item 3.** A workspace's **Auto-join channels** table lists the organization's patterns as **Org-wide**, but the pattern is edited on the **Slack** page. What the workspace's table allows is attaching a bundle to such a pattern, and the resulting rule covers just that workspace's matching channels.

**Item 4.** Reject this one. Whoever can rename a channel can move it into or out of a pattern, and moving it in lets Claude use the bundle's federated connections there unless the channel includes a guest or is shared outside its workspace. Elevated credentials should stay out of broad patterns like this. Add a blocked channel pattern for name shapes that must never carry access; those channels stay off-limits, except in some Enterprise Grid setups.